Only requests that a customer directs may be billed to that customer's Claude Platform organization by a product built on the Claude API. Within that rule, the decision about who pays is made per request, and it is the product that makes it. Anthropic set out this arrangement for linked billing, a feature that it made available in beta on November 17, 2026.